**Q: I've been keeping my slash-command workflow's progress in a `.local.md` file so it carries over between invocations. Is that actually what the plugin-dev guidance for Claude Code recommends?**

It is. Keeping persistent state in `.local.md` files is the first of five state management best practices in `advanced-workflows.md`, a reference of the command-development skill in the plugin-dev plugin (`anthropics/claude-plugins-official`). Its deployment example uses `.claude/deployment-state.local.md` this way.

The other four practices concern how you treat that file. Write complete state files atomically. Validate the state file by checking its format and completeness. Remove stale state files as cleanup. Finally, document the state file formats. The reference labels these atomic updates, state validation, cleanup and documentation.